**Q: I suspect one of our hooks dumps huge amounts of text into Claude Code sessions. Can telemetry measure hook output size?**

It can on Claude Code v2.1.280 or later. From that version, the `claude_code.hook_execution_complete` OpenTelemetry event includes these size attributes:

* `stdout_chars`: stdout characters summed over the matching hooks that succeeded
* `additional_context_chars`: total characters of `additionalContext` that the matching hooks returned
* `system_message_chars`: the same total for `systemMessage`
* `initial_user_message_chars`: the same total for `initialUserMessage`
* `num_outputs_persisted`: how many hook outputs exceeded the 10,000-character cap and were saved to a file by Claude Code

A nonzero `num_outputs_persisted` points straight at oversized output. If these attributes are missing, check whether the client runs a version older than v2.1.280.